**Q: Now that Claude has extended thinking, I assume telling it to reason step by step is pointless. Is that right?**

No. Anthropic's article "Best practices for prompt engineering for 2026" (November 10, 2025) does rank the two. It says extended thinking, a Claude feature that automates structured reasoning, is generally preferable to manual chain of thought (CoT) prompting when it is available. Its technique guide lists extended thinking with Claude 4.x. Manual CoT means asking in the prompt for step-by-step reasoning before the answer.

The same article also calls the approaches "complementary, not mutually exclusive." According to Anthropic, explicit CoT prompting can still be beneficial for complex tasks even when extended thinking is available, so a hard analytical prompt can use both.